Data that Anthropic can't recover is the consequence of deleting an AWS KMS key that protects Claude data. It makes no difference whether the key covers a workspace on Claude Platform or an entire organization on Claude Enterprise. The warning applies to anyone who adds or attaches a key through the feature named customer-managed encryption keys (CMEK).